**Q: `singleDouble` vs `doubleSingle`: I always mix them up. Which one puts the double lines on the sides of a Claude Code mod's `Box`?**

That's `'singleDouble'`. Both are values of the `borderStyle` prop on a `Box` element in a mod's `ui.render` tree, and in the terminal they are opposites:

- `borderStyle: 'singleDouble'` draws thin lines on the top and bottom and double lines on the sides. Its top edge is `╓──╖`.
- `borderStyle: 'doubleSingle'` draws double lines on the top and bottom and thin lines on the sides. Its top edge is `╒══╕`.

A way to remember it: the first word in each name describes the top and bottom, and the second word describes the sides. If you want double lines on all four edges, use `'double'` instead.